**Catching wrong signs, impossible downtime and mismatched NCRs**

Sales order and fulfilment lines are negative in NetSuite and positive in Infor M3, so quantity signs need checking. Downtime records can end earlier than they begin, or state a duration at odds with their own timestamps. A nonconformance report (NCR) can cite a production work order with a different part or date. Code tests each row for these problems, writes any failure as a named entry in `integrity_flags`, counts it and reports it, with no silent repair. The Claude for Manufacturing plugin assigns this work to its `data-consolidate` skill.